Aiko's cooking app has an agent that searches the web and brings back recipes. Each reply arrives as prose with a line like "Prep time: 15 minutes | Cook time: 10 minutes." She has written parsing code to pull out the title, turn "15 minutes" into a number, and split ingredients from instructions, and it breaks whenever the formatting differs between responses.

That parsing burden is what an app built on the Claude Agent SDK carries when it takes the agent's free-form text. Structured outputs remove it: Aiko defines the shape she wants as a JSON Schema and gets typed fields back, for example:

```json
{
  "name": "Chocolate Chip Cookies",
  "prep_time_minutes": 15,
  "cook_time_minutes": 10,
  "ingredients": [
    { "item": "all-purpose flour", "amount": 2.25, "unit": "cups" }
  ]
}
```

Here `prep_time_minutes` is already the number 15, and ingredients come as separate items that her UI can display directly.